Noor builds a language-quiz widget in React and has a tangle of effects that open the connection to Claude, copy its colors and fonts, and redo everything when the user changes appearance. She would like to delete most of it.

The MCP Apps SDK has two hooks for this in `@modelcontextprotocol/ext-apps/react`. `useApp` creates and connects the `App` instance. `useHostStyles` takes that instance and the host context, the object in which Claude passes its theming data, then applies the theme, CSS variables and fonts and re-applies them on the `hostcontextchanged` event.

```tsx
import { useApp, useHostStyles } from "@modelcontextprotocol/ext-apps/react";

function Widget() {
  const { app } = useApp({
    appInfo: { name: "my-app", version: "1.0.0" },
    capabilities: {},
  });
  useHostStyles(app, app?.getHostContext());
  return <div className="card">…</div>;
}
```

For Anthropic Sans to load, her UI resource lists `https://assets.claude.ai` in `_meta.ui.csp.resourceDomains`.